Emptying an output folder looked harmless to a release manager, but Claude Code flagged the command as a critical-path removal, meaning an `rm` or `rmdir` aimed at a protected directory such as the filesystem root:

```bash
rm -rf "$DIR"/*
```

Claude Code flags a glob or trailing slash directly under a shell variable because the command becomes a removal from the filesystem root when the variable is empty. The same form under a positional parameter such as `$1` or `$@`, as in `rm -rf "$1"/*`, counts when nothing in the command gives the parameter a value.

To pass this check, he can use a literal path or guard each expansion so the shell stops with an error when the variable is unset or empty:

```bash
rm -rf "${DIR:?}"/*
```

Under a variable that is normally set, such as `$HOME`, the fix is a literal path.